The `vertex-raw-predict` format is for a model gateway that accepts the `rawPredict` requests of Claude Models on Google Cloud (Google managed). A self-hosted Claude Managed Agents server using it gets no Google credential. It sends the gateway's own credential, from a `credentials` block that is unchanged from the other formats. The URL must end in `/{model}:rawPredict`, and `model_map` values can't contain a colon.

```yaml
inference:
  provider: gateway
  gateway:
    url: "https://llm-gateway.example.com/v1/projects/my-project/locations/global/publishers/anthropic/models/{model}:rawPredict"
    format: vertex-raw-predict
    model_map:
      claude-opus-5-6: "claude-opus-5-6"
```